The required AnnData contents for scvi-tools, as listed in the data preparation reference of the scvi-tools skill in Anthropic's Bio-Research plugin, come in three parts. Raw integer counts go in `adata.X` or in `adata.layers["counts"]`, and sparse format is OK for them. A DataFrame of cell metadata goes in `adata.obs`. A DataFrame of gene metadata goes in `adata.var`.

```python
adata.X                 # or adata.layers["counts"]: raw integer counts
adata.obs               # cell metadata DataFrame
adata.var               # gene metadata DataFrame
```